Data access for the Google Cloud identity of Claude Code's self-hosted Agent Proxy is granted per bucket or per dataset, without admin roles. To let sessions run BigQuery queries through the proxy, also grant the identity BigQuery Job User on a project. For each bucket that sessions can write to, turn on both uniform bucket-level access and public access prevention.